Daniel has inherited a five-year-old codebase full of conditional branches for features that launched long ago. He wants to delete the dead paths, but he worries that removing the wrong branch will change what customers see.

The LaunchDarkly plugin for Claude includes CodeControl skills for this cleanup. Claude audits the project for feature flags that are stale or fully launched, and it removes finished flags from the code. On Daniel's worry, the plugin's listing says that Claude uses LaunchDarkly as the source of truth so that production behavior doesn't change. To start, Daniel installs the plugin from the Claude plugin marketplace, signs in to LaunchDarkly when prompted, and asks a question that the listing gives as an example: "Which flags are stale and safe to remove?" He can then ask Claude to remove the finished flags from his code.